A flight-delay claims agent talks to an airline-data API whose login works in two steps: send a long-lived client secret, receive a short-lived token, then use the token. The developer has vaulted the secret on Claude Managed Agents and plans to let a sandbox script do the login.

That plan exposes the token. An `environment_variable` vault credential appears in the sandbox as a placeholder, and the real value is substituted on outbound requests only. Responses are not redacted. A client that exchanges the secret for a session token, as in an OAuth client-credentials grant, receives that token in the sandbox in readable form, where any code the agent runs can see it.

Perform the exchange in your own application, outside the sandbox, and store the resulting token in the vault. The agent's scripts then use the vaulted token and never run the login step.